**Q: If a table is mostly dollar figures, does the datapack-builder skill just put $ on every row for consistency?**

No. Under Rule 5 of the datapack-builder skill in Anthropic's Investment Banking plugin, each metric in a mixed table gets the format that suits it. The skill illustrates this with a segment analysis:

```
Segment Analysis, 2022, 2023, 2024
Retail Revenue, $50.0, $55.0, $60.0
  Stores, 100, 110, 120
  Revenue per Store, $0.5, $0.5, $0.5
```

Retail revenue and revenue per store measure money, so they carry $. The store count is a count of things, so it stays in plain number format even though it sits between two dollar rows.